Memory in Claude Managed Agents, the feature that lets an agent keep what it learns from one session to the next, mounts onto a filesystem. Claude reads from it and writes to it with bash and code execution tools, the same ones it already uses for agentic work. Anthropic described this design in its changelog on April 23, 2026, when the feature became available in public beta.